**Worked example: sorting structured-output calls for `anthropic` Python SDK 1.x**

An order-processing project defines a Pydantic model named `Order` and requests structured output in four places. On 0.x the calls look like this:

```python
schema = {"type": "json_schema", "schema": Order.model_json_schema()}

client.beta.messages.parse(..., output_format=Order)         # A
client.messages.count_tokens(..., output_format=Order)       # B
client.messages.stream(..., output_format=schema)            # C
client.beta.messages.count_tokens(..., output_format=schema) # D
```

Calls A and B pass a class and need no edit. In 1.x, `output_format=SomeModel` continues to work on the `parse()`, `stream()` and `tool_runner()` helpers and on the non-beta `messages.count_tokens()`, provided the value is a type.

Call C hands a dict to `messages.stream()`. That helper now raises `TypeError` for a dict, as do `messages.count_tokens()` and `beta.messages.stream()`.

Call D resembles B but follows another rule. Unlike its non-beta sibling, `beta.messages.count_tokens()` never accepted a class, and 1.x removes its `output_format` parameter altogether. The parameter is likewise gone from `beta.messages.create()` and from batch params.

Both dict calls move the schema into `output_config`:

```python
client.messages.stream(..., output_config={"format": schema})            # C
client.beta.messages.count_tokens(..., output_config={"format": schema}) # D
```

Had either call already carried an `output_config` with an `effort` entry, `"format"` would join that dict beside `effort`. The sorting rule for the remaining code follows the value: a raw dict or TypedDict goes to `output_config={"format": {...}}`, and a class name passed to one of the helpers stays.